To find out why costs crept up, the developer of a fitness-coaching app has been logging whole Claude API request bodies and comparing consecutive ones by eye. The rise began when she changed the thinking configuration partway through conversations.

That change invalidates the prompt cache, as do changes to `effort`, `speed`, the system prompt, or a tool definition. After any such change, the first step is to confirm that cache reads have not dropped. If they have, cache diagnostics shows where the prefix diverged, which replaces the manual comparison.

The location matters because the cache is a byte-exact prefix match running through tools, then the system prompt, then messages. Everything after the point of divergence is written again instead of read, so an early mismatch affects more of the request than a late one.